A data engineer named Wen asked Claude to run a slow integration suite in a browser-based session, and the command was cut off before it finished. His first idea was to split the suite into a dozen tiny pieces by hand so that each would squeeze under whatever limit had stopped it.

The limit he may have hit is a known time constraint of Claude Code cloud sessions, the sessions that run on cloud infrastructure instead of a local machine. Commands that Claude runs have default timeouts. So do SessionStart hooks, one of the hooks that run scripts at session lifecycle events. Neither default is fixed: both kinds of timeout can be changed. Rather than reshaping his test suite around the default, Wen can raise the timeout for the commands Claude runs, and do the same for a SessionStart hook if his startup script needs more time.